Sending a user to approve an app and requesting a token are separate jobs in a Zoom integration, and each has its own address. Token requests go to `https://zoom.us/oauth/token`, while authorization happens at `https://zoom.us/oauth/authorize`. The Zoom plugin for Claude, a partner-built plugin in the GitHub repository anthropics/knowledge-work-plugins, names these the token URL and the authorization URL in its guide to Zoom's OAuth flows.